Every week a permit clerk copies messages out of the office's shared inbox and pastes them into Claude, then flips between four coworkers' calendars hunting for an open hour.

The Microsoft 365 connector for Claude Desktop covers both chores, and four Microsoft Graph permissions decide how far it reaches. `Mail.Read` reads the member's own mail, while `Mail.Read.Shared` reads that mail plus mailboxes shared with the member. `Calendars.Read` reads the member's calendar events, while `Calendars.Read.Shared` reads events on the member's calendars and shared calendars and finds free meeting times. The clerk's tasks depend on the two `.Shared` permissions. All four are marked **Default** and pre-selected under **Access** on the **Microsoft 365** card of the Claude for Government Config page, and each must also be approved on the agency's Microsoft Entra app registration.